For a quarterly report, an operations manager at a software reseller wants to list when each of her team's Slack channels first got Claude. Some channels were set up one way and some another, and she worries the dates will not be comparable or will shift after edits.

The `created_at` attribute answers her. In the `anthropic_beta_claude_tag_slack_channel` data source of the Anthropic Terraform provider (public beta), which reads a channel set up for Claude Tag, `created_at` is a read-only string giving the time the channel was set up, by whichever route. It does not change for as long as `id`, the channel's `slch_` identifier, does not change.

```hcl
output "set_up_at" {
  value = data.anthropic_beta_claude_tag_slack_channel.sales.created_at
}
```

With a data source block named `sales`, this output stays the same through later edits to settings, provided the `id` is the same.